**Timeline: an inquiry after the questions go out (rfq-to-quote)**

The rfq-to-quote skill in Anthropic's Claude for Manufacturing plugin takes a request for quote (RFQ) to a finished quote over several sittings. This illustrative sequence follows one inquiry after the estimator has sent the questions.

1. **The customer stays silent.** Once the stale interval passes, the inquiry surfaces as *stale*. The interval comes from `MFG_RFQ_STALE_DAYS`, from the profile, or defaults to 5 business days, per `customer-inquiry-intake`. The provisional recommendation and still-open questions come with it, so the estimator can quote with exclusions or drop it deliberately. An inquiry already declined never appears this way, since it has been decided.
2. **The status holds.** Stale alters visibility only. Silence never cancels, declines, closes or no-bids the inquiry. Letting an RFQ go quiet is how it joins the unbid book, a metric of this chain.
3. **Some answers arrive.** Partial replies are normal. The chain re-scores on what came in and leaves the other questions open.
4. **A revised RFQ arrives.** It supersedes the original, and the chain resumes against the revision instead of running twice.
5. **A drawing moves to a new revision.** Step 7, the design step, runs again for the affected lines, yielding a new model, a new geometry estimate and a new Gate 3, where the estimator confirms the design. The earlier yes covered the earlier revision alone, so hours and price follow from the fresh confirmation.
6. **The customer counters on price.** The part is unchanged, so step 7 does not re-run and CAD is never reopened. The `quote-build` skill re-derives from the stored operation record, and the revised quote passes Gate 4, the estimator's release, like any other.